# Terminal walkthrough: pointing the `ant` CLI at an EFS workspace

An engineer at a company that offers Enterprise Frontier Safeguards (EFS) to its customers on Claude Platform has two jobs to do from a laptop: onboard a customer, then send a test Messages API request through the workspace where EFS is about to be turned on.

**Job one: onboarding.** On your own machine, the credential for onboarding calls (the user profile and eligibility list calls) is CLI sign-in. If the same calls later move into an automated workload, the credential changes to a Workload Identity Federation token with the `workspace:developer` scope.

**Job two: the test request.** Here the workspace matters, because a Messages API request uses whichever workspace its credential acts on. The engineer signs in under a CLI profile for the intended workspace, then activates that profile and confirms the result:

```bash
ant profile activate <profile>
ant auth status
```

Skipping the second command is risky. A request that goes out through some other workspace can come back successful without EFS having applied, so a normal response proves nothing about routing. `ant auth status` is the confirmation step.

**Before EFS goes on.** Suppose the workspace is an existing one that already carries traffic. Three things must happen first: the user profiles of its customers get approved, their IDs get sent, and any other traffic moves out of the workspace. After EFS is on, Anthropic can refuse requests that lack an approved user profile ID.

The two failure modes look different from the terminal. A request without an approved ID in an EFS workspace can be refused, while a request through the wrong workspace can quietly succeed.